**Q: I've done plenty of Gradle work. Just tell me which libraries a Kotlin MCP client that talks to Claude pulls in.**

The Kotlin client in the Model Context Protocol (MCP) "Build an MCP client" tutorial declares four dependencies in `build.gradle.kts`, all resolved from Maven Central: the MCP Kotlin SDK 0.16.0, the Ktor CIO client 3.2.3, the Anthropic Java SDK 2.15.0 and SLF4J Simple 2.0.17.

```kotlin
val mcpVersion = "0.16.0"
val ktorVersion = "3.2.3"
val anthropicVersion = "2.15.0"
val slf4jVersion = "2.0.17"

repositories {
    mavenCentral()
}

dependencies {
    implementation("io.modelcontextprotocol:kotlin-sdk:$mcpVersion")
    implementation("io.ktor:ktor-client-cio:$ktorVersion")
    implementation("com.anthropic:anthropic-java:$anthropicVersion")
    implementation("org.slf4j:slf4j-simple:$slf4jVersion")
}
```

Note that Claude is reached through `anthropic-java`, the Anthropic Java SDK, even though your code is Kotlin. To see whether newer versions exist, check the GitHub releases page at https://github.com/modelcontextprotocol/kotlin-sdk/releases.